A film post-production house gives each department its own area in HashiCorp Vault Enterprise. The render team's key-value engine sits at `render-kv`, and Vault's certificate was signed in-house. The team wants its self-hosted Claude Managed Agents server to keep vault credentials there.

Each detail maps to a `secret_store` setting:

```yaml
secret_store:
  type: hashicorp_vault
  address: https://vault.example.com
  prefix: agents/
  namespace: render
  mount: render-kv
  ca_cert_file: /etc/cma/vault-ca.pem
  token_file: /run/vault/token
```

`address` is required and is Vault's `https://` URL. `prefix` is required too, and for this type it must end with `/`. `mount` is the path of the KV version 2 secrets engine and defaults to `secret`. `namespace` names the Vault Enterprise namespace, which holds both the mount and the login method. `ca_cert_file` is the path of a PEM file with the certificate authority that signed Vault's certificate. Exactly one login method must be set, and this example uses `token_file`.